**Q: If I ask Claude Tag in Slack to fix a bug, the pull request goes up under my GitHub name, right? I'm wary of having code I didn't write attributed to me.**

No, it won't carry your name. Claude has its own GitHub identity, the Claude GitHub App, and that app is the author of anything Claude Tag opens on GitHub. A pull request from Claude lands in your team's review queue just as one from a colleague would, so reviewers find it in the usual place. It also links back to the Slack thread where the request started, which lets a reviewer trace the change to the original bug report and the discussion around it.